`sshHostProgramsPreinstalled` switches Claude Desktop to the remote server and Claude Code that an administrator preinstalled on an SSH host, but it doesn't clean up what came before. The copies that Claude Desktop put in `~/.claude/remote/srv/` and `~/.claude/remote/ccd-cli/` before the key was on aren't removed by the app. They remain on the host until someone deletes them. That deletion belongs to each SSH user, not root, once every connecting device has the key on and no work runs from the copies.